The NVIDIA OpenShell demo in anthropics/claude-quickstarts keeps three credentials apart. The org credential, from `ant auth login` or `ANTHROPIC_API_KEY`, runs `ant apply` and creates Claude Managed Agents sessions, and the host script `start.sh` drops it from the poller's environment. The environment key stays on the host; it can claim any session queued to the self-hosted environment and act as that session's worker. A sandbox holds nothing but a token issued for its one session.